**The `UserCustomToolResult` event (Managed Agents, Rust)**

`UserCustomToolResult` tells a Rust client that a custom tool call, one its own code would execute, has a result. In a Claude Managed Agents stream (beta), the server's result can show up before the call. On this event, remove `custom_tool_use_id` from the map of approved calls that are waiting and add it to a closed set. Ignore any `AgentCustomToolUse` whose ID is in that set.

```rust
use anthropic::types::beta::sessions::events::BetaManagedAgentsStreamSessionEvents as Event;

let mut closed = std::collections::HashSet::new(); // before the loop

match event { // `approved` is a HashMap of allowed calls, keyed by ID
    Event::AgentCustomToolUse(call) if closed.contains(&call.id) => {}
    Event::UserCustomToolResult(result) => {
        approved.remove(&result.custom_tool_use_id);
        closed.insert(result.custom_tool_use_id);
    }
    _ => {}
}
```